The creator of an online quiz night would like a thumbs-up button that sends a small piece of structured data instead of a chat message. The Zoom Video SDK for Web has a command channel, which sends data with `commandClient.send()`. The command client is obtained from the main SDK client.

```javascript
const commandClient = client.getCommandClient();
await commandClient.send(JSON.stringify({ type: 'reaction', emoji: '👍' }));
```

This is the example payload shown in the Zoom plugin's guide to the SDK. It builds an object with a `type` of `'reaction'` and an `emoji` field, turns it into a JSON string with `JSON.stringify`, and passes that string to `send()`. The call is awaited because the guide describes all SDK operations as async. The quiz creator runs this line when a player presses the button.